A documentary producer received a complaint about a music clip in her film and hopes for a ruling that her use was legally permitted. The doctrine she has in mind is fair use, and the infringement-triage skill in the ip-legal plugin of Anthropic's claude-for-legal repository does not decide it as a matter of law. The skill's reason is that fair use "is fact-intensive and reserved for the attorney and, ultimately, the court."

Fair use is still part of the copyright triage. Claude is told to walk it alongside ownership, registration, access, substantial similarity and, if applicable, DMCA safe harbor, giving each factor a flag and a direction. If her role in the practice profile is Non-lawyer, the skill also warns that relying on "it's fair use" based on the triage alone has legal consequences, and it adds a one-page brief to bring to an attorney.